After a reorganization at a publishing house, the administrator who set up the Claude Enterprise headcount feed is moving to an editorial job with a lower role. The developer of the finance dashboard expects the feed's credential to lose its permissions on Monday and is blocking out time for an outage.

No outage is coming. The credential is an Admin API key, and Admin API keys belong to the organization, not to the user who made them. A key created in claude.ai does not expire. Downgrading the creator's role leaves each key active with its original scopes.

The same is true if the creator departs entirely. Removing them from the organization, or deprovisioning them through the identity provider, ends their own access but not their keys. One caution follows: a key's secret still works for anyone who has a copy.